A spreadsheet that Claude generated with the code execution tool in an earlier Claude API request can still be there for a follow-up request, such as one asking for a chart of the same data. Files live in the tool's sandboxed container, so the follow-up has to run in that container again. With programmatic tool calling, where a script running in the container invokes tools, Python variables carry over as well. The value that links the requests is `container.id`: read it from a response and pass it along in the later requests.